**Concretely, what state survives when a Claude Managed Agents session sits idle and I message it again later?**

Two things survive, on different schedules. The first is the conversation history, which Claude Managed Agents (in beta) keeps until you delete the session.

The second is the sandbox, the environment that holds the agent's files and installed tools. When the session goes idle, the platform takes a checkpoint of it. That checkpoint covers the full sandbox state: the filesystem, installed packages, and any files the agent created. A repository it edited or a library it installed is still there on the next turn.

Sandbox state has a time limit that history lacks. It is preserved for only 30 days after the sandbox is created, and a session resumed after that starts from a fresh sandbox.